The Python list `details_to_extract` shows one way to define what Claude should extract when summarizing a sublease agreement. Each of its six strings names a category and gives the specific items in parentheses:

```python
details_to_extract = [
    "Parties involved (sublessor, sublessee, and original lessor)",
    "Property details (address, description, and permitted use)",
    "Term and rent (start date, end date, monthly rent, and security deposit)",
    "Responsibilities (utilities, maintenance, and repairs)",
    "Consent and notices (landlord's consent, and notice requirements)",
    "Special provisions (furniture, parking, and subletting restrictions)",
]
```

These points are an example for sublease agreements; the developer decides which information a summary should include.